**Q: We're designing a claims agent around the advisor tool. Is it enough to let the cheap model figure out when a case is hard?**

That is the weak point of the pattern. In the Claude API advisor tool (beta `advisor-tool-2026-03-01`), a cheaper driver model does the work and a more capable advisor model is on call. Asking the driver to recognize hard cases demands the very judgment it is missing. The pattern works best when a cheap signal gates the consult, and for claims that could be a payout threshold or a fraud score band. In the Claude Cookbook cost optimization eval (August 9, 2026), where Haiku and low-effort Sonnet drivers chose for themselves, the misses were borderline escalation cases on which they never consulted the Opus advisor.